Membership in the right Claude Console organization decides how you reach the self-hosted version of Claude Managed Agents. Someone whose organization was already given access signs in to the Claude Console and switches over to that organization. Anyone who still needs access has to request it, and the Anthropic account team is the contact for requests about self-hosted Claude Managed Agents.